`egress.allowed_hostnames` is the self-hosted Claude Managed Agents server setting that lists the hosts that the egress gateway, `cma-egress`, connects to. While the gateway is on, sandboxes reach the internet only through it, and it connects to no host outside this list. Entries must be exact public hostnames, such as `api.github.com`, with no wildcards. Include each host that your agents' commands download from.